Three teams at a logistics startup share one platform engineer, and on Monday each wants something different. One needs a new database cluster, another has outgrown its current one, and a third has a new hire who needs a login and network access. The MongoDB Atlas plugin for Claude addresses these requests through the feature listed as "Manage Atlas infrastructure." It can create and upgrade clusters, which covers the first two teams. It can manage database users and IP access lists, which covers the third. Before changing anything, the engineer can also use the plugin to inspect cluster metadata across his projects and organizations. All of this is done through Claude in natural language.